**Course profile: AI Fluency for Scientists (beta)**

AI Fluency for Scientists is a course on Claude Academy, and it is currently labeled beta. It is a structured program that teaches scientists how to approach their work in an AI-fluent way. The course consists of 40 lessons and runs about 3 hours from start to finish. Finishing it does not earn a completion badge.

The intended learners are working scientists in the life sciences. That audience covers three kinds of researcher: those at the bench, those doing computational work, and those in clinical roles. Prior experience with AI is not required, so a researcher who has never used an AI tool can enroll.

Three abilities define what a learner should be able to do at the end:

1. **Get help with sensitive data while keeping it unshared.** The learner can obtain help analyzing sensitive data without sharing the data itself.
2. **Request answers that can be checked.** The learner asks for responses in which the code, the assumptions and the sources are all shown.
3. **Delegate a whole workflow and test the outcome.** The learner hands off an entire workflow and then tests whether the result can be trusted.

Two of these three abilities concern verification. One makes an individual answer open to inspection, and the other puts the result of a delegated workflow to a test. The remaining ability concerns what the scientist hands over in the first place.